A 30-day ceiling on container data applies to one of the tools available through the Claude Messages API (`/v1/messages`). Its containers persist, so the feature is stateful by nature and does not qualify for zero data retention, whether the arrangement is Legacy ZDR or Enterprise Frontier Safeguards ZDR (EFS ZDR, in beta). HIPAA readiness does not cover it either. The feature with this retention period is the code execution tool, `code_execution`.